A lab manager at a university asks Claude to summarize the team's meeting notebook. Claude finds it in search, but opening it fails with this message:

```
mime type 'application/msonenote' is not allowed
```

The notebook is a OneNote file, and Claude's Microsoft 365 connector doesn't support OneNote. With a work or school account like hers, notebooks still appear in search results, which makes them look available, yet attempts to read them return that error. The way around it is to export the pages or sections she needs to Word or PDF and keep the exports in the same library. Both formats are ones the connector can read, so she can then ask Claude to summarize the exported document instead of the notebook.